**Replacing an earlier MCP proposal with a newer one**

When a new Specification Enhancement Proposal (SEP) takes the place of an older one in the Model Context Protocol (MCP), the replacement is recorded in both documents. The older SEP gets a new value in its `Status` field, and the replacing SEP declares the replacement in its header. For the old proposal the value is `superseded`. For the new proposal the header entry is a `Supersedes:` line.